An alternate supplier is not able to begin shipping right away, so the value of an alternate-source search lies in beginning it early. The claude-for-manufacturing plugin builds this reasoning into its supplier-caused flag contract, the handoff from the `root-cause-capa` skill to the sourcing skill. As the fourth and final action on receipt of the flag, `supplier-quote-request` is directed to note requalification lead time.